# Pre-rollout checklist: programs and settings for Claude Desktop SSH sessions on macOS and Linux

Use this list when devices run an application allowlist or receive settings from more than one system. It covers programs that start during SSH remote sessions in Claude Desktop.

**The sign-in helper is allowed.** From Claude Desktop 4.16336.0, `ssh` shows its prompts through a helper named `claude-ssh-askpass`, and both Claude Desktop and `ssh` must be able to start it. On macOS it is `Claude.app/Contents/Helpers/claude-ssh-askpass`. On Linux it sits in the `resources` folder of the app's installation. A blocked helper leaves the app unable to ask about trusting a host key that isn't on record, and `ssh` then refuses that host.

**You expect `/usr/bin/ssh` on Macs.** When `sshClientPath`, the key that pins an `ssh` program, is unset, Claude Desktop runs `/usr/bin/ssh` to read the user's SSH configuration. That run opens no connection.

**You know where the companion tools come from.** With a pinned program, Claude Desktop looks in its directory for `ssh-keygen` and `ssh-add`. If they aren't there, it uses `ssh-keygen` from the user's `PATH`, and `ssh-add` from the operating system's own OpenSSH or else the `PATH`.

**The pin appears in every settings system.** A value delivered by device management is canceled when a bootstrap server or the Enterprise Admin Console leaves `sshClientPath` out.

**Paths match platforms.** A bootstrap server should send the macOS path only to Macs and the Linux path only to Linux devices.